"Proceed with deployment? (yes/no)" is the last line of an example Claude Code slash command for releasing a version to an environment. Earlier lines have Claude confirm that the environment's configuration exists, that the version is valid and that the cluster is reachable, using an inline bash call to `kubectl cluster-info`. The steps are updating the manifest, applying configuration, monitoring rollout, verifying pod health and running smoke tests, and the current version is documented for rollback. This is `/deploy`, from the plugin-dev plugin in anthropics/claude-plugins-official, which sets `allowed-tools: Bash(kubectl:*), Read`.